**Handling an unfamiliar Purview answer**

Code that processes Claude project uploads from the Compliance API activity feed may meet a Microsoft Purview label answer of a kind it was not written for. The correct reading is "not known": the code should not conclude that the file is labeled, nor that it is unlabeled. This rule applies to the `type` inside `purview_sensitivity_labels`, the field on `claude_project_document_uploaded` activities that describes the sensitivity labels of the file from which the document's text was extracted.